**How many domains can I put in a web tool filter on Claude Managed Agents?**

*Q: I have about 90 sites I want my agent to search. Can they all go in `allowed_domains`?*

No. In Claude Managed Agents, each `allowed_domains` or `blocked_domains` list on a `web_search` or `web_fetch` entry in the `configs` of `agent_toolset_20260401` takes 1 to 64 domains. Every domain must be 1 to 255 characters long, and the same domain cannot appear twice in one list.

Breaking any of these rules returns a 400 `invalid_request_error`. The check runs when you create or update an agent, and when you create or update a session with a request that supplies `tools`. To get under 64, check whether several of your sites share a parent domain, because a listed domain also covers its subdomains.